**`virtualText` and `$.ui.view` for Claude Code mods**

`virtualText` joined a mod's prompt decorations in Claude Code 2.1.300, dated October 14, 2026. It is text drawn in the prompt box that never enters the draft or the submitted prompt. `$.ui.view` arrived for mods in that version as well. Called with an `agentId`, it shows that agent's transcript in the main view when you ask, and called with an empty object, it goes back.

```js
$.ui.view({ agentId })  // show the agent's transcript in the main view
$.ui.view({})           // go back
```